**Q: Where in the round does report generation go? Scripting my hill-climb loop and unsure about ordering.**

It goes after the eval runner has exited. In `/claude-api hillclimb`, the claude-api skill's workflow for iterating on a Claude app against a fixed eval, the HTML report is regenerated every round, alongside the status table. You run a report builder with `node` or `bun` and point it at the flow directory, `.claude/hillclimb/<flow>/`, which holds that effort's rounds.

The ordering matters because the runner appends results as cases finish. A builder started while it is still appending would score the current variant on an incomplete set of cases. A round therefore runs like this: apply the change, launch the runner, wait for it to exit, then update the status table and rebuild the report.